Some vendor-comparison reports from a wedding-planning app miss contract terms, and the founder wants to bolt a second, smarter Claude model onto the first.

Claude Platform favors tuning one model before adding another, in three steps. First, sweep effort on the current model: run the same test tasks at each effort level and record score and spend. Most workloads end there, with no second model. Second, if the sweep still shows a quality gap, price the stronger model alone at low effort. Third, consider a pairing, either an advisor (a smaller model escalating hard decisions) or an orchestrator (a frontier model delegating bulk work). A pairing is justified only if it beats the single model's whole curve of score against spend. Beating one point on that curve is not enough, because a different effort setting may reach the same score for less.